**`pollIntervalMs` and `tasks/get` polling (MCP Tasks extension)**

`pollIntervalMs` is the suggested polling interval, in integer milliseconds, that a server can include with a task under SEP-2663, the Model Context Protocol (MCP) Tasks Extension proposal created 2026-04-27. Clients poll for completion by sending `tasks/get` requests and SHOULD respect this value when deciding how often to do so. The interval MAY change over the task's lifetime. Servers MAY rate-limit a client that polls more frequently than the recorded value. The SEP is Final and historical, so the current specification governs.